When a question put to the partner-built Zoom plugin for Claude concerns authentication or scopes, the destination skill is `zoom-oauth`. If it concerns API operations instead, it goes to `zoom-rest-api`. Both routes start from `zoom-general`, the skill that serves as the plugin's triage layer, and both appear in the routing list of "Interview Answer: Routing with zoom-general", a reference file in the anthropics/knowledge-work-plugins GitHub repository.